Using sparse worktrees in Claude Code, through the `worktree.sparsePaths` setting that checks out only chosen directories, involves the repository's shared `.git/config`. For as long as a sparse worktree exists, git needs an entry enabled there. Claude Code cleans it up once the last worktree is gone, provided that Claude Code put it there; otherwise the entry is left in place. Its name is `extensions.worktreeConfig`.